**Leave the token as it is**

While paging through members' saved Claude instructions, a junior developer named Priya notices that each response ends with a string like `cGFnZV90b2tlbl9leGFtcGxlXzE3MzQ1Njc4OTA=`. It looks decodable, and she wonders whether she could unpack it and build her own values to jump ahead.

She shouldn't. On the Claude Compliance API's beta endpoint `GET /v1/compliance/organizations/{org_uuid}/user_preferences`, available for Enterprise organizations, that string is the `next_page` token. It belongs in the `page` query parameter of the following request. Clients must treat it as opaque, meaning they neither parse nor interpret its contents, because the format may change without notice.

Priya stores the value she received in `NEXT_PAGE` and sends it back unchanged:

```bash
curl -G https://api.anthropic.com/v1/compliance/organizations/$ORG_UUID/user_preferences \
    --data-urlencode "page=$NEXT_PAGE" \
    -H 'anthropic-version: 2026-10-21' \
    -H "Authorization: Bearer $ANTHROPIC_COMPLIANCE_API_KEY"
```